**Q: Our organization is on zero data retention. Am I right that we have to use the Console, not Terraform, to change `safeguards_storage` to `internal`?**

A: Yes. Organizations with zero data retention must use the Console to change to `internal`. In the Anthropic Terraform provider's `anthropic_beta_workspace` resource, `inference_data_privacy.safeguards_storage` sets where the data retained by Anthropic's safeguards systems goes, and `internal` means no External Storage.

The other two values have specific effects for these organizations. Setting `none` turns retention off and detaches this field's External Storage. Changing to `external` turns retention on. To detach under zero data retention, write:

```terraform
betas = ["efs-2026-10-01"]
inference_data_privacy = {
  safeguards_storage = { none = {} }
}
```

A detach takes effect some time after the apply.